A genealogy site has Claude turn scanned-letter transcripts into family summaries, and sometimes Claude calls a records-lookup tool midway. The PHP developer streams the answer, then rebuilds it afterward from a pile of arrays: one for text pieces, one for tool argument fragments, one for token counts.

The Anthropic PHP SDK ships a class for this job, `Anthropic\Lib\Streaming\MessageAccumulator`. A stream delivers a message as deltas, small incremental pieces, and the accumulator puts them back together. Its finished message holds the tool input already parsed, the stop reason and the usage, so the hand-built arrays can go.

```php
use Anthropic\Lib\Streaming\MessageAccumulator;

$accumulator = MessageAccumulator::forMessages();
foreach ($stream as $event) {
    $accumulator->accumulate($event);
}
if (!$accumulator->isComplete()) {
    throw new RuntimeException('The stream ended early');
}
$message = $accumulator->message();
```

Tool input that isn't valid JSON comes back empty, so the lookup code still validates it before running.